The Felt Maps plugin on the Claude marketplace includes a group of tools for working with map layers. Among them are `get_map_layers`, `get_layer_properties`, `update_layer_properties`, `delete_layer`, `duplicate_layer_to_map`, `inspect_layer_columns` and `poll_layer_processing_status`. The plugin connects Claude to Felt, a platform for creating, analyzing and sharing interactive maps.